**Q: Max number of headers on a Claude custom connector?**

Four. A custom connector, meaning a remote MCP server that you add to Claude by its URL, accepts up to four request headers. You enter them in the **Add custom connector** dialog before clicking **Add**, giving each one a name, a value, and a required or optional setting. Claude then stores the values and sends the headers on every request to the server. Work out which headers your server needs before saving, because request headers can't be changed once the connector has been added; changing them means removing the connector and adding it again. Request headers are available on Free, Pro, Max, Ultra, Team, and Enterprise plans.